A container in the docker-memory demo of Anthropic's claude-quickstarts repository handles one managed-agent session and then goes away. It downloads the session's memory store to `/mnt/memory/<store-slug>`, serves the agent's tools, syncs memory edits back while the session is running, and exits. Because the memories are kept on the server, the containers themselves are disposable.